# Comparison: ways to control model, effort and output length in Claude Code 2.1.76 to 2.1.80

Claude Code added several model controls in releases 2.1.76 through 2.1.80. They differ in where they are set and what they affect.

| Control | Release | Where it is set | What it does |
|---|---|---|---|
| `/effort` | 2.1.76 | Slash command | Sets the model effort level |
| `effort`, `maxTurns`, `disallowedTools` | 2.1.78 | Frontmatter of agents shipped in a plugin | Configures those agents |
| `effort` | 2.1.80 | Frontmatter of skills and slash commands | Overrides the model effort level when the skill or command is invoked |
| `ANTHROPIC_CUSTOM_MODEL_OPTION` | 2.1.78 | Environment variable | Adds a custom entry to the `/model` picker |

The custom picker entry has two optional companion variables for display, formed by appending `_NAME` and `_DESCRIPTION` to `ANTHROPIC_CUSTOM_MODEL_OPTION`.

Output length changed in 2.1.77, and the two numbers apply to different models. The default maximum output token limit rose to 64k tokens for Claude Opus 4.6. The upper bound rose to 128k tokens for both Opus 4.6 and Sonnet 4.6.

Each of these releases carried other additions too. Along with `/effort`, 2.1.76 delivered the `PostCompact` hook, which fires after compaction finishes, and `-n` / `--name <name>` for naming a session at startup. The 2.1.78 agent fields came with `${CLAUDE_PLUGIN_DATA}`, a variable for plugin state that persists through plugin updates and that `/plugin uninstall` prompts about before deleting. The 2.1.80 frontmatter change shipped beside `source: 'settings'`, a plugin marketplace source whose entries are written inline in settings.json.